At two in the morning an on-call reliability engineer gets an alert: users in one region report failing Zoom calls. She needs to know whether the trouble sits on their machines or somewhere on the way to Zoom, because that decides whom she wakes up.

The probe-sdk skill of the partner-built Zoom plugin for Claude, in Anthropic's knowledge-work-plugins GitHub repository, covers this under Incident Response Validation. During outage or performance alerts, Zoom Probe SDK tests are run from the affected geographies. The purpose is to distinguish local device failures from Zoom/service-zone path issues. Incident response is then routed based on network and protocol-specific findings. Following this scenario, she runs the tests from the region that raised the alert, reads which kind of failure the results point to, and directs the incident accordingly.